# Decision guide: controlling cloud, VS Code and restricted sessions in Claude Code

Each situation below depends on a change that arrived in Claude Code 2.1.359 on January 5, 2027.

**You want Claude to stop talking in your own cloud session on Claude Code on the web.** Press Stop. The release narrowed that control so that it ended Claude's current reply and nothing else.

**You want everything in that cloud session to halt.** Stop alone is not enough. Background agents were left running by the change, so stop them separately.

**You are about to run `/autofix-pr` and care about its mode.** Expect auto mode. The command was changed to start its cloud session that way unless auto mode is turned off, so check that setting before you run it.

**The VS Code panel will not continue a session.** Check whether the session belongs to another account and whether telemetry or feature flags are off. Under those conditions the panel was changed to refuse. Use `/fork`, which continues the session in a copy.

**A `--restricted` session has to message beyond its own group.** The release limited these sessions to messaging their own subagents and teammates, except from cloud sessions. Choose between two options:

- Keep the limit by leaving `--tools` as it is.
- Allow more by naming SendMessage in `--tools`.